Archiving a Claude Enterprise MCP tunnel leaves its tokens unrevoked, so they have to be dealt with first. On the tunnel's page in claude.ai, reached from **Organization settings > Tunnels**, an Owner or Primary Owner goes through both token sections, **Setup tokens** and **Connect tokens**. For each token, they open its three-dot menu and choose **Revoke**. Selecting **Archive** comes after that.